Mateo already has a parser for claude.ai chat messages and points it at a local session transcript. It recognizes every block, then crashes while looking for an integration name on a tool call.

Most of his parser carries over. Content blocks from the Claude Compliance API endpoint `GET /v1/compliance/apps/sessions/local/{local_session_id}/messages` are discriminated on `type`, the field that says which kind of block each one is. The values are `text`, `tool_use` and `tool_result`, the same as in the claude.ai chat-messages endpoint.

Two differences call for changes. The tool variants omit `integration_name` and `mcp_server_url`, so Mateo's code must stop requiring them for local sessions. In addition, `text` blocks carry a `truncated` flag, a boolean defaulting to false, which his parser should read and keep:

```json
{"type": "text", "text": "Running the tests now.", "truncated": false}
```